**Where do skill scan results show up for admins?**

*Q: We turned on skill scanning for Claude Desktop on third-party (3P). I've clicked through the whole Enterprise Admin Console and can't find a report. Which page am I missing?*

You aren't missing a page, because the Enterprise Admin Console doesn't display scan results. Skill scanning is the check that looks for signs of malicious content in skills that users create or upload, and its results leave the app only as telemetry. Set `otlpEndpoint`, and Claude Desktop sends scan records to your organization's own OpenTelemetry collector, where you can review them.

Check a second setting while you're there. As long as `otlpDesktopLogLevel` is `off`, Claude Desktop sends no scan records, even with an endpoint configured.